The `tools` array on a Claude Managed Agents agent object holds three kinds of entries: the agent toolset, the MCP toolset and custom tools. It does not hold MCP server connections, which have a field of their own, the `mcp_servers` array. Both are top-level fields of the agent, and both are optional, so an agent can be created through `/v1/agents` without either one.